Halfway through building a genealogy app, a developer has Claude writing family-history booklets as Word files through the `docx` Agent Skill. What is missing is a routine that digs the booklet's identifier out of the Messages API response.

With the Python SDK, the routine starts from an empty value, walks the content blocks, and checks two types before reading any ID:

```python
file_id = None
for block in response.content:
    if block.type == "bash_code_execution_tool_result":
        if block.content.type == "bash_code_execution_result":
            for output in block.content.content:
                file_id = output.file_id
```

The first check selects result blocks from the code execution tool's Bash sub-tool, which runs the Skill's code. The second confirms that the block holds an execution result, whose items are the generated files. If nothing matches, `file_id` stays `None`. This loop parses the result types returned by current code execution tool versions, such as `code_execution_20260521`.